For a short answer like the name of a capital city, a script calling the Claude Messages API may want just the first piece of text in the reply. That text is not stored directly in `content`, which is an array of blocks, so the script has to pick a block by its `type` before reading from it. With the JSON reply held in the shell variable `response`, this `jq` filter does the picking and returns the text of the first text block:

```bash
echo "$response" | jq -r 'first(.content[] | select(.type == "text")).text'
```